The `egress` and `ingress` items in the example NetworkPolicy for Claude Code's self-hosted Agent Proxy need adjusting to your Kubernetes cluster. For every host in the same cluster that sessions call, add an `egress` item for its pods and port. If your network plugin matches cluster IPs, allow the cluster IP of DNS and of those hosts as well. When neither monitoring nor a load balancer reads port `8081`, delete this entire item, `ports` included:

```yaml
- from:
    - namespaceSelector:
        matchLabels:
          kubernetes.io/metadata.name: <monitoring-namespace>
  ports:
    - port: 8081
```